"Could you look at the spreadsheet export in my Downloads folder?" Tomasz, a data analyst, asked Claude Code, and the read was refused. A week earlier he had set `permissions.blockReadsOutsideWorkingDirectories` to `true` in a settings file, expecting it to affect only the shell commands that run in Claude Code's Bash sandbox.

The key, which requires Claude Code v2.1.257 or later, reaches further than shell commands. When it is `true`, Claude's file tools, such as Read and Grep, also refuse most reads outside the working directories. That explains why the export, which sat outside those directories, could not be opened.

Tomasz should not treat the key as a complete wall, either. The file tools refuse most outside reads rather than all of them, some files stay readable, and in some cases the block skips sandboxed commands.